Custom tools are functions you write so that Claude can handle tasks it cannot do reliably alone. The Claude with Amazon Bedrock course on Claude Academy uses reminders as its example and names three gaps that such tools fill. Claude might know the current date but not the exact time. It doesn't always handle time-based addition well, especially when counting many days into the future. It also has no built-in way to set a reminder. Each gap is closed by a custom tool written for that specific job.